**`PostToolUse` hooks and backgrounded commands in Claude Code**

The timing of `PostToolUse` hooks changed in Claude Code 2.1.359 (January 5, 2027) on Bedrock, Vertex and Foundry, and in sessions with telemetry off. When a message from the user moves a running command to the background, the hooks fire before the command has ended, and they get no output. To keep commands in place instead of moving them to the background, set this environment variable:

```
CLAUDE_CODE_DISABLE_BACKGROUND_TASKS=1
```